# Decision guide: `GOPRIVATE`, `GONOSUMDB` or neither

When an agent in Claude Managed Agents (beta) builds Go code in a cloud environment with `limited` networking, the right setup depends on where each module is hosted and whether `proxy.golang.org` has the version cached. `allowed_hosts` below is the environment's list of hosts the sandbox can reach.

| Situation | What to do |
| --- | --- |
| Module on a well-known public host such as `github.com`, `golang.org` or `k8s.io` | Most of these are fully served by `proxy.golang.org` and `sum.golang.org`, so they need neither setting. |
| Module on another host, version already cached by the proxy | Only the checksum lookup fails. Have the agent run `go env -w GONOSUMDB=go.example.com`, and skip both the host entry and `GOPRIVATE`. |
| Module on another host, version not cached | Add the host, and any separate host that stores the code, to `allowed_hosts`. In each session, have the agent run `go env -w GOPRIVATE=go.example.com` before fetching. |
| Both settings in use | Repeat every `GOPRIVATE` host in `GONOSUMDB`. |

Here `go.example.com` stands for the module's host, and several hosts are separated by commas. You cannot move a host into the first row yourself, because Anthropic maintains the list of well-known module hosts and `allowed_hosts` has no effect on it.

Trust comes before either setting. Each one stops Go from checking a module against `sum.golang.org`, so reserve them for hosts you trust.

Timing matters as well. Go modules named in the environment's `packages` field are installed before the agent can run `go env -w` for either setting. Modules from other hosts should instead be installed while the session is running.